**Q: We're on Enterprise Grid. Our workspace has its own Claude app install, and the org-wide install covers us as well. If I uninstall ours, is Claude gone along with our data?**

Not necessarily. When the Grid is connected to Claude and an org-wide installation also includes your workspace, Claude keeps working there after you uninstall the workspace's own app, and the Claude data might not be deleted.

To get the data deleted, order matters: first ask a Slack Org Owner or Org Admin to remove the workspace from the org-wide installation, and uninstall afterward. If you want to keep the data, leave the workspace's own installation in place.